**Briefing: How Claude Becomes Specific to a Legal Organization**

Anthropic's guide for the legal industry describes three building blocks for tailoring Claude to a firm or legal department. Connectors give it access to the firm's matter data. Skills teach it to complete particular legal tasks in a repeatable way. Plugins bundle skills, connectors and subagents (helper agents that Claude can delegate to) into installable packages for a single practice area.

**Connectors.** An MCP Connector opens one specific data source to Claude over the Model Context Protocol (MCP). MCP is an open standard under which Claude queries the provider's system directly instead of working from an uploaded copy. The guide says this matters in legal work because confidentiality and privilege have to be preserved end to end.

**Skills.** A skill is a reusable, encoded workflow. Anthropic calls skills valuable in legal work, "where consistency, oversight and accuracy are not optional," and says they are best applied to work with a standard format. Two examples appear in the guide: a review skill for non-disclosure agreements (NDAs) holds the firm's playbook and fallback positions, and a citation skill enforces Bluebook or local format.

**Plugins.** A plugin delivers these pieces as one package. Anthropic launched its initial legal plugin in early 2026. Because lawyers have different areas of expertise and focus, the plugins that followed expand beyond that first one and line up with more specific practice areas.

Each block answers a different question for an organization adopting Claude: connectors settle which data it can reach, skills settle how it performs a recurring task, and plugins settle how a practice area receives the set.